An office administrator watches files pile up because one employee writes every demand the firm sends out. He asks whether another firm has escaped the same bottleneck. Anthropic's case study of EvenUp describes a California firm with 1,500+ active cases, 250 of them in litigation at any given time, that ran all demand writing through one person and carried a 45-day backlog. After adopting EvenUp, it cleared the backlog. Demands that had taken a month came to take about ten minutes, and attorney review moved 75% faster. After filing suit, the firm sharpened arguments into mediation briefs with AI Drafts, EvenUp's Claude-supported drafting product, which helped settle a traumatic brain injury case well into six figures. In one early slip-and-fall case, the first offer came back 10x higher than expected.